Two teammates are arguing over a Model Context Protocol (MCP) tool that takes no arguments. One wants stray input tolerated, and the other wants it rejected. SEP-1613, created on 2025-10-06, lists four valid values for `inputSchema`, the field describing a tool's input, when a tool has no parameters:

- `true` accepts any input and is the most permissive choice.
- `{}` is equivalent to `true`, so it also accepts anything.
- `{ "type": "object" }` accepts any object, whatever properties it holds.
- `{ "type": "object", "additionalProperties": false }` accepts only the empty object `{}`.

The lenient teammate can use `{ "type": "object" }`, while the strict one wants the last form. Neither may use `null`, which the SEP prohibits. As SEP-1613 is a historical record, they verify their choice against the current MCP specification.